When HIPAA readiness is enabled, Anthropic records an email address alongside the customer's acceptance of the Business Associate Agreement (BAA). In Claude Models on Google Cloud (Anthropic managed), that address is the same one Anthropic uses for notices about setup and the service. It is the contact email address, which you type into the Anthropic setup flow while creating the Anthropic organization for your Google Cloud project.